**Q: We're tidying up old projects and I'm nervous about the delete call. What exactly goes away when I remove a Slack channel from Claude Tag, and can I undo it?**

Remove Slack Channel in the Claude Tag beta API, `DELETE /v1/organizations/claude_tag/slack_channels/{id}`, deletes in two stages. The channel's stored settings and its Bundle Targets are deleted at once. After that, in the background, the removal deletes the channel's sessions and their transcripts, its memory, its routines and the artifacts published from it. There is no undo, and none of this can be restored. The Slack side is left alone: the channel in Slack and its messages are unchanged.